**How an MCP server ends an SSE stream early under SEP-1699**

These steps follow SEP-1699, a Model Context Protocol (MCP) proposal created on 2025-10-22 for the Streamable HTTP transport. They apply to a server that answers over server-sent events (SSE) and wants to avoid holding one connection open for a long computation. The proposal is a Final, historical record, so check the current MCP specification and its changelog for the authoritative requirements before building on it.

1. **Prime the client as the stream starts.** The server MUST immediately send an SSE event made of an `id` and an empty `data` string. This prepares the client to reconnect with that event ID as the `Last-Event-ID`.

2. **Say how long to wait.** The server SHOULD send an SSE event with a `retry` field, which indicates how long the client should wait before it reconnects. The field exists to prevent clients from reconnecting or polling excessively, and clients MUST respect it.

3. **Disconnect when it suits the server.** At any point after an event ID has been sent to the client, the server MAY disconnect at will. It does not need to have sent the JSON-RPC response first.

4. **Expect the client to come back.** The client interprets the disconnection the same way as a network failure and attempts to reconnect.

The steps carry different levels of obligation. The priming event is mandatory for the server, the `retry` field is recommended, and the early disconnect is optional. Step 3 also depends on step 1, because the permission to disconnect begins only after the client has been sent an event ID.